**Q: What happens if my request carrying a tool result fails on a flaky network? Does the Managed Agents call just move on?**

It doesn't move on. In a Claude Managed Agents session with async tools (the agent keeps working while calls run), a call that waits on your client keeps waiting until it has an answer. A lost confirmation or a lost result leaves that call open, so send both kinds of reply with extra retries. The Python SDK lets you raise the retry count for these requests with `with_options`:

```python
def send(reply) -> None:
    client.with_options(max_retries=100).beta.sessions.events.send(session.id, events=[reply])
```

Route your `user.tool_confirmation` and `user.custom_tool_result` events through a helper like this one.